A reader who wants to see how an MCP group's charter has changed over time, and on what dates, turns to the end of the document. There, a Model Context Protocol Working Group or Interest Group records each charter version with its date and what was altered. SEP-2149, a Final process proposal created on 2025-01-15, names this closing part of its charter template the Changelog.